**The `"name"` field in a Bedrock `"document"` object**

`"name"` is one of the required fields in the `"document"` object that carries a PDF to Claude on Amazon Bedrock. It holds the filename without its extension. For a file called `earth.pdf`, the value is `"earth"`. The Python dictionary below shows the field in context, with `file_bytes` standing for the PDF's binary contents:

```python
{"document": {"format": "pdf", "name": "earth", "source": {"bytes": file_bytes}}}
```